**Read and Send iMessages: A Claude Extension for Apple's Messages App**

Read and Send iMessages is an extension listed in the Claude marketplace on claude.com. It connects Claude to the iMessage app on macOS so that Claude can send, read and manage messages through Apple's Messages app.

One use that the marketplace listing suggests is catching up. A user can ask Claude to summarize their recent messages and to help them understand which of those messages matter most.

The extension works by using macOS automation features to interact with the Messages app. Access is gated by the operating system: before the extension can reach either Messages or Contacts, macOS shows security prompts, and the user has to grant permission explicitly. Until that permission is given, the extension does not access those apps.

The extension provides four tools:

- `send_imessage`
- `search_contacts`
- `read_imessages`
- `get_unread_imessages`

Although it operates through Apple's Messages app, Read and Send iMessages has no affiliation with Apple Inc., and Apple has not endorsed it.